After a suspension ends, not every held Linked billing connection (Claude Platform OAuth, beta) may resume refreshing. A hold marks a customer's refresh token as possibly used. Only one recorded as `invalid_grant` is released; one recorded as `lost` remains. In Python:

```python
if tokens.hold_reason == "invalid_grant":
    save_tokens(connection_id, replace(tokens, on_hold=False))
```

The refresh samples keep the reason in `hold_reason` (`holdReason` in TypeScript, Java and PHP; `HoldReason` in C# and Go) and the flag in `on_hold` (`onHold` and `OnHold` respectively).